**Briefing: limits placed on Claude by the ip-legal cold-start-interview skill**

The cold-start-interview skill belongs to the ip-legal plugin in Anthropic's claude-for-legal repository. It learns a user's intellectual property practice through an interview and records it in a practice profile. Among the failure modes it lists for Claude to avoid, four concern when the interview runs, what it accepts and what it offers.

**When to run.** The interview is not an every-session routine. Claude checks the plugin config before anything else; in the skill's words, "If it's populated, you're done."

**What to accept as a posture.** An enforcement posture describes when and how a practice acts against apparent infringement, and the skill does not want a generic one written down. A reply like "we send letters when it's a real problem" calls for a gentle push toward the concrete trigger. The skill's sample question asks what the lawyer does upon seeing an Instagram account that uses a near-identical mark on unrelated goods.

**What to offer.** Before proposing a skill to the user, Claude is to check which skills the ip-legal plugin actually contains. The purpose is to avoid promising something the other skills can't deliver.

**What to hand off.** Two kinds of work sit deliberately outside the plugin: drafting patent claims and giving an opinion of counsel. A user who requests either one is to be directed to a patent attorney or prosecutor.